**Design systems (beta) and `artifactsDesignSystemPlugins`**

Design systems were added in beta by Claude Desktop v7.37095.0 (2026-11-24) for Design and Slides, the beta features for making designs and slide decks in third-party (3P) deployments. With a design system, Claude uses a brand's colors, type and logos. People add their own design systems in Settings. Listing plugins in `artifactsDesignSystemPlugins` offers those design system plugins to everyone.